Accenture, Mastercard and Visa are among Anthropic's solutions and ecosystem partners for its commerce agent blueprints, which help teams build shopping and merchant agents on Claude. The three companies are working with Anthropic to enable clients and merchant communities to use the blueprints, and a business adopting the blueprints can choose to work with these partners.